An interactive-fiction game on Claude Fable 5.2 consults a second model for plot advice in the opening chapters, then must stop doing so without restarting the player's story. Dropping the consultant produces a 400.

Removing the Claude API advisor tool (beta `advisor-tool-2026-03-01`), or changing its `model` or `caching`, edits `tools` and invalidates earlier thinking blocks. The history-editing check that rejects this is enforced for every account on Claude Opus 5.6, Claude Sonnet 5.6, Claude Fable 5.2 and Claude Mythos 5.2.

To make the change mid-conversation, the game sets `thinking.block_binding.prefix_mismatch_behavior` to `"drop_block"` and enables the beta `thinking-binding-controls-2026-08-01`. The setting must be present on the request that makes the edit and on every later request, so sending it once is not enough. The game also keeps the advisor beta header, so that old `advisor_tool_result` blocks are accepted.